**`/model` and `/config` save your choice in Claude Code**

`/model` in Claude Code switches the model and saves that value as your default for new sessions. `/config` behaves in a similar way, writing a changed setting to your settings files. Both follow the general pattern that commands run inside a session mostly save what you choose. The model picker offers an exception: run `/model` and press `s` on a model's row to switch for the current session only.